**Briefing: preparing a Claude Cowork setup for Claude Fable 5**

Anthropic's article "Working with Claude Fable 5 in Claude Cowork," published July 16, 2026, makes three recommendations for the setup around the model. Claude Cowork is Anthropic's agentic AI system for knowledge work.

**Tools.** Daily tools come first: email, calendar, documents or the team's chat. Every connection broadens what Claude can do without the user pasting material in. Anthropic describes Claude Fable 5 as good at judging when a tool is worth using. If the answer is in a chat thread or on the calendar, it goes and gets it instead of waiting for directions.

**Voice.** Each new model brings its own writing defaults. Users may notice that Claude Fable 5 writes in a more terse or hard-to-follow style in longer sessions. Prompts or project instructions can change this, and Anthropic offers the sample line "use plain, straightforward, direct language." Where a document needs a particular voice, Claude can read the user's past writing through connectors or existing files and save what it finds as a skill, a saved procedure that it can call on for similar work later. People who use memory should look now and then at what Claude has stored about their writing preferences.

**Older instructions.** Skills and memory files written for an earlier model often contain corrections that the earlier model needed. Anthropic warns that these can constrain a new model when carried forward, and it proposes having Claude Fable 5 audit them with this prompt:

"Go through my skills and saved memory. Which still fit, and which were written for an older model?"